**Q: anthropics/financial-services: where are the slash things like `/comps` kept, and where's the headless deployment config?**

They are in two different places. Commands are slash actions that the user triggers explicitly, such as `/comps`, `/earnings` and `/ic-memo`. They are stored with the vertical plugin they belong to. The headless deployment pieces are called managed-agent wrappers, and each agent has its own directory for them:

```
plugins/vertical-plugins/<vertical>/commands/   # slash commands
managed-agent-cookbooks/<slug>/                 # managed-agent wrappers
```

A managed-agent wrapper in Claude for Financial Services consists of an `agent.yaml` file, depth-1 subagents and steering examples. Subagent delegation (`callable_agents`) is marked as a Research Preview capability. Commands differ from skills in how they start: Claude draws on skills automatically when relevant, while a command runs when you trigger it.